Some engineering teams want frontier developer features from day one while Amazon Web Services (AWS) takes care of billing and sign-in. Anthropic has a path built for such teams, and it opens up the Anthropic API (application programming interface) in full. That path is Claude Platform on AWS, one of the options for running Claude on AWS that Anthropic covers in its on-demand webinar "Enterprise Transformation with Claude on AWS: Paths to Production".